Prompt injection, where instructions hidden in text an agent reads steer what it does, has a network consequence in Claude Managed Agents (beta): it could use any host the sandbox can reach to copy files out. Every entry in a cloud environment's `allowed_hosts` list is therefore a possible exit for data. Two rules apply when you fill in the list. Include only hosts that you operate or trust, and stay away from `*.` wildcards and from shared-hosting domains on which anyone can publish content.